**Sending an agent's finished files to a directory outside the working directory**

Self-hosted sandboxes in Claude Managed Agents (beta, header `managed-agents-2026-04-01`) have no `/mnt/session/outputs` directory, and the worker doesn't upload deliverables. Suppose you want them in `/srv/reports` while the working directory stays `/workspace`. A location outside the working directory is possible with an SDK worker only. These steps use Python.

**Step 1. Find where the context is created.** `AgentToolContext` is the execution context for tool calls. It defines the working directory and the path policy, and it can download the session's skills. For a claimed work item `work` and an SDK client `client`, the setup looks like this:

```python
from anthropic.lib.tools.agent_toolset import (
    AgentToolContext,
    beta_agent_toolset_20260401,
)

async with AgentToolContext(
    workdir="/workspace", client=client, session_id=work.data.id
) as env:
    # skills downloaded to /workspace/skills/<name>/
    tools = beta_agent_toolset_20260401(env)
```

The three arguments supply the working directory, the client and the session ID, which is taken from `work.data.id`. One module provides both the context class and the toolset function.

**Step 2. Widen the path policy.** Add `/srv/reports` to the context's `allowed_roots` option (TypeScript: `allowedRoots`; Go: `AllowedRoots`). It lists the directories, on top of the working directory, that `read`, `write`, `edit`, `glob` and `grep` can reach.

**Step 3. Name the directory in the agent's system prompt.** Give the full path, `/srv/reports`.

**Limit to keep in mind.** `allowed_roots` is a guardrail for those five file tools and not a sandbox. It neither grants nor removes anything for `bash`, which the confinement does not constrain.